**Q: I have a spreadsheet of token counts for all our prompt templates, measured on the older Haiku. Tokens are tokens, so I can reuse it for Claude Haiku 5.5, yes?**

No, those figures will run low. A tokenizer is what splits text into the tokens a model counts, and Claude Haiku 5.5 uses a newer one that counts the same text as about 30% more tokens. A template recorded at 10,000 tokens would come to roughly 13,000. The difference matters most near the pricing boundary: Claude Haiku 5.5 costs $0.10 / $0.50 per MTok for prompts of 100K tokens or fewer and $0.50 / $2.50 above that, so a prompt listed at 80K tokens could now be about 104K and fall in the higher tier. Remeasure the templates for Claude Haiku 5.5.